# Troubleshooting: unexpected OpenTelemetry traces with async tools in Claude Managed Agents

These entries cover Claude Managed Agents (beta, header `managed-agents-2026-04-01`) sessions that have async tools and are traced with OpenTelemetry. Spans are supported in these sessions. A span is a trace's record of one piece of work, and a turn span is the span for a period in which the status is `running`. Each symptom below can be normal behavior.

**Symptom: I can't find a span for the agent's script.**
None exists. Scripts, which make calls for the agent, don't get an OpenTelemetry span. For a call that the API runs, look under the turn span in which it ran.

**Symptom: a call seems to be missing from the trace.**
Check whether the call has an event. A call without an event gets no span, so searching the trace for it finds nothing.

**Symptom: one turn shows up as several turn spans.**
A turn span doesn't always match a whole turn. It covers a single period of `running`. When the turn goes idle at `requires_action`, that period is over, and the next period of `running` gets a different turn span. A turn that pauses this way has more than one.

**Symptom: a call span and a model request cover the same time.**
The span of a call that the API runs can overlap model requests. The overlap alone is no sign of a broken trace. It does mean that adding call durations to model request durations can count the same time twice.

To investigate a single turn, first note whether it went idle at `requires_action`. If it did, gather all of its turn spans before drawing conclusions about its calls.